**Step three of a text editor implementation: "Implement security measures"**

Implementing security measures is the third of four steps in building support for the Claude API text editor tool (`str_replace_based_edit_tool`), after setting up file helpers and writing the call handler. It adds validation and security checks of four kinds:

* File path validation, to prevent directory traversal (paths that escape the intended directories)
* Backups created before changes are made
* Graceful handling of errors
* Permissions checks

All four are written by the developer, since the tool runs in the developer's environment.